**`"inline_agents": {"type": "disabled"}` under both settings**

Disabling `inline_agents` in both `subagents` and `workflows` restricts a Claude Managed Agents (beta) agent to the saved agents that you list, and each setting then needs at least one listed agent. This matters for MCP access. A saved agent is limited by declaring only the servers it needs, while an inline (unsaved) agent can't be limited that way.

```json
{
  "multiagent": {
    "type": "multiagent_20261001",
    "subagents": {
      "type": "enabled",
      "inline_agents": { "type": "disabled" },
      "predefined_agents": ["agent_01J8XkN5uT3vHpLqRfWdY2"]
    },
    "workflows": {
      "type": "enabled",
      "inline_agents": { "type": "disabled" },
      "predefined_agents": ["agent_01Lm4cV8yQ2tNs7XbKdR5h"]
    }
  }
}
```

Amazon Bedrock doesn't offer `multiagent_20261001`.